**Q: I saw a plugin called Eksplane in the Claude marketplace. What is it for?**

Eksplane is a Claude marketplace plugin whose listing describes it as "Eksplane for AWS". It gives Claude skills for working with the Eksplane AWS/EKS platform across its lifecycle. According to the listing, the skills let you try the whole platform without an AWS account and practise on it, set it up, add environments, onboard applications, deploy and review plans. That range runs from a first trial with no AWS account through to shipping releases and checking changes before they are applied. Alongside the skills, the plugin includes the read-only Eksplane MCP server.